**Q: FastMCP tools have to return strings, correct? I've been serializing every result by hand.**

They don't. According to the Python guide in Anthropic's mcp-builder skill (anthropics/skills repository), FastMCP, the high-level framework in the official MCP Python SDK, supports multiple return types beyond strings. With a `TypedDict` return type, FastMCP handles serialization:

```python
class UserData(TypedDict):
    id: str
    name: str
    email: str

@mcp.tool()
async def get_user_typed(user_id: str) -> UserData:
    return {"id": user_id, "name": "John Doe", "email": "john@example.com"}
```

For complex validation, the guide uses a Pydantic `BaseModel` as the return type, and the schema is generated automatically:

```python
class DetailedUser(BaseModel):
    id: str
    name: str
    email: str
    created_at: datetime
    metadata: Dict[str, Any]

@mcp.tool()
async def get_user_detailed(user_id: str) -> DetailedUser:
    user = await fetch_user(user_id)
    return DetailedUser(**user)
```